The effort level that suited a workload on Claude Mythos 5 was chosen from that model's results. After switching to Claude Mythos 5.2, test the levels again with a new effort sweep, and collect fresh cost and latency baselines. Inherited text needs attention as well. System prompts, skills and other instructions designed for earlier models should be reviewed when they are brought over to `claude-mythos-5-2`.